A call that gets retried could leave a duplicate in a set of books if nothing marked it as the same request. Orla, the bookkeeping service, guards against a retry turning into a second transaction by having every write made through its connector for Claude take an idempotency key, a value that identifies repeated attempts as one operation. The rule covers all writes through the Orla connector, not just some of them.